`client.Messages.New` in the Anthropic Go SDK accepts `option.WithOpenTelemetryConversationID` as a request option, meaning an option given to an individual call. Its position is after the context and the params:

```go
message, err := client.Messages.New(ctx, params, option.WithOpenTelemetryConversationID("conv_42"))
```

Used this way, `WithOpenTelemetryConversationID` attaches the OpenTelemetry conversation ID, `"conv_42"` in this example, to that single Claude API call.